**`basicInfo`/`supportedFeatures` and `basicInfoEntries`/`featureEntries`**

`basicInfo` and `supportedFeatures` are the diagnostic report fields that the Zoom Probe SDK docs show, while the README of the `zoom/probesdk-web` sample also references `basicInfoEntries` and `featureEntries`.

```text
Docs:                           basicInfo / supportedFeatures
Sample README also references:  basicInfoEntries / featureEntries
```

The Probe SDK validation notes in the partner-built Zoom plugin for Claude (GitHub repository anthropics/knowledge-work-plugins) call this report shape drift, and they recommend using an adapter layer for diagnostic report fields.